Nadia is writing a maintenance-window runbook for a tabletop-game rules assistant on Kubernetes. She wants the order of work for adding an outbound proxy, and she wants to know which part can't be undone.

The egress gateway of self-hosted Claude Managed Agents, `cma-egress`, installs in five steps:

1. Build and push the gateway's image.
2. Create the certificate authority and the gateway key.
3. Remove the sandboxes of earlier sessions.
4. Turn on the server's side.
5. Turn on the sandboxes' side.

Step 1 is one command:

```bash
docker buildx build --platform "$PLATFORM" -f kubernetes/egress/Dockerfile -t "$REGISTRY/cma-egress:$TAG" --push .
```

Step 3 is the irreversible one. It permanently deletes the `/workspace` files of every session in the environment, finished sessions included, so the runbook should copy needed files beforehand. An environment that has run no sessions skips that step.